**Q: If Claude opens a browser in Cowork, it's looking at the same tabs and saved passwords I have open, isn't it?**

It isn't. Claude Cowork's built-in browser, announced on August 26, 2026 for the Claude desktop app, is separate from the browser you use. Anthropic sums it up as "It's Claude's browser, not yours," and says that with it Claude never sees your tabs, bookmarks, or passwords. Nothing is shared from your own browser unless you choose to share it, such as by bringing over logins site by site. The Claude in Chrome extension is the other option, and it does work by giving Claude access to your own browser.